Mei Ling writes automation for an agricultural equipment maker and is building a small internal tool for the company's workload identity setup with Anthropic. The tool must add new rules, show all existing ones, and open a single rule on request.

Those three features map onto federation rule endpoints in Anthropic's beta Organization API. Create Federation Rule is `POST /v1/organizations/federation_rules`. List Federation Rules is `GET /v1/organizations/federation_rules`, the same path with a different method. Get Federation Rule adds the rule's ID:

```
GET /v1/organizations/federation_rules/{federation_rule_id}
```

Her tool has to authenticate all three with an OAuth access token that has the `org:admin` scope, because Admin API keys are not accepted. That token comes from `ant auth login --scope org:admin` or from a workload identity federation (WIF) rule.